Between eval runs of a Claude app, a developer may need to change the variant being tested, the model, the number of reps (repeated runs of a case), or the timeout. These settings are command-line options in the claude-api skill's scaffold: `--variant`, `--model`, `--reps` and `--timeout-s` respectively. No particular JavaScript runtime is required between the two supported ones, since `node` and `bun` can each execute the file, which is named `runner-scaffold.mjs`.